**Suggesting a change to the Ruby SDK docs**

Opening an issue is the way to propose a correction or addition to the documentation hosted at platform.claude.com/docs/en/api/sdks/ruby. Those pages document the `anthropic` gem, the library through which Ruby programs call the Claude API. The request to use an issue for such suggestions comes from the CONTRIBUTING.md file of anthropics/anthropic-sdk-ruby, the GitHub repository of the Anthropic SDK for Ruby.